**`sessions.events.send` and the next turn**

`sessions.events.send`, when it delivers a `user.custom_tool_result` (the output of a custom tool your code ran), starts the next turn of a Claude Managed Agents session. The Claude Cookbook's Python client loop then reopens the event stream to read that turn. With that loop, a session with one custom tool round trip shows two `anthropic.sessions.events.stream` spans in its OpenTelemetry trace, one before the send and one after. Span names come from Claude's beta tracing and can change between versions.